Declaring an MCP server in `mcp_servers` is one of two places where the server is mentioned in a Claude Managed Agents agent definition. The second is the `tools` list, where an entry points back to the server by the `name` it was given, not by its URL. If the declaration named the server `"github"`, the entry repeats that string. Its type is `mcp_toolset`, and in Python it is written:

```python
{"type": "mcp_toolset", "mcp_server_name": "github"}
```